Three headers and one query parameter make up the link-status request in Claude Platform OAuth linked billing (beta):

```
authorization: Bearer $ANTHROPIC_AUTH_TOKEN
anthropic-version: 2026-10-21
anthropic-beta: user-profiles-search-2026-08-30
```

The token is the operator service account's access token, and its variable should be set only where cURL runs. The query parameter carries the app's client ID and is the reason that Anthropic demonstrates `GET /v1/user_profiles/{id}` with cURL. That parameter, `oauth_app_id`, isn't sent by the Anthropic SDK, so the request goes directly over HTTP.